Does the service Claude should reach from Slack take an API key, a password or a private key? Is there a pipeline or secrets manager that should rotate those secrets? Do you have to audit what is stored, or need Claude to stop using a particular credential? A yes to any of these questions points to Claude Tag Bundle credentials, which Claude Enterprise organizations manage with the beta Claude Tag API.